**Q: I remember a customer saying Claude on Vertex AI doubled their development speed. Do I have the number right?**

A: The figure quoted on Anthropic's Claude on Google Cloud page is smaller than that. Gunjan Patel, Director of Engineering, Office of the CPO, said: "With Claude running on Vertex AI, we saw a 20% to 30% increase in code development velocity." That range is one company's reported result, as stated by Patel. Speed was not the only benefit Patel described: running Claude on Google Cloud's Vertex AI, Patel said, not only accelerates development projects but also enables the company "to hardwire security into code before it ships."